**Q: What upkeep does an MCP tunnel with the "This is a beta tunnel" banner need while we build its replacement?**

Watch the certificate. The old tunnel's server certificate expires after 90 days, so confirm that certificate renewal is running, on Helm or on Docker Compose depending on how you deployed it.

Should the tunnel's token or key leak during this period, follow the response procedure for a research preview tunnel. Leave the old install's chart untouched as well: this kind of Claude Enterprise tunnel can't be upgraded in place, and with Argo CD or `helm template` nothing stops chart 3 from replacing the install.